**Q: I thought `axScreenReader` worked from any Claude Code settings file. Mine seems to be ignored now. What happened?**

Its scope was narrowed. The release notes for Claude Code 2.1.307 (October 21, 2026) recorded that, since version 2.1.305, the `axScreenReader` screen reader setting applies only when it comes from one of three places: user settings, managed settings, or settings passed with `--settings`. The same limit covers `CLAUDE_AX_SCREEN_READER` when that variable is set inside a settings `env` block. Note the dates: the change was listed under 2.1.307 but took effect in 2.1.305. If your value lives in any other settings layer, move it to one of those three.